Older should mean cheaper, reasons the developer of a hostel-review responder, who keeps it on Claude Opus 5 to save money. The tool uses about 10 million input and 2 million output tokens a month.

Base prices per million input / output tokens say otherwise:

| Model | Price | Month at base price |
| :--- | :--- | :--- |
| Claude Fable 5.2 | $8 / $40 | $160 |
| Claude Opus 5 (legacy) | $5 / $25 | $100 |
| Claude Opus 5.6 | $4 / $20 | $80 |
| Claude Sonnet 5.6 | $2 / $10 | $40 |
| Claude Haiku 5.5 | From $0.10 / $0.50 | From $2 |

In the current lineup, only Claude Fable 5.2 costs more than Claude Opus 5. Claude Opus 5.6, the current Opus model, is cheaper per token, as are Claude Sonnet 5.6 and Claude Haiku 5.5. The monthly column assumes equal token counts and no batch or caching discounts.